**To save space I'd like to decode Compliance API `next_page` tokens, store only the useful part, and rebuild them later. Reasonable?**

Don't do it. Both kinds of pagination value in the Compliance API are opaque strings: the cursors returned as `first_id` and `last_id`, and the page tokens returned as `next_page`. Their internal format is not stable, so code that parses them will break without notice, even if it works today. Store the whole string exactly as you received it, and pass it back unchanged in the matching parameter: `last_id` as `after_id`, `first_id` as `before_id`, and `next_page` as `page`.